A plumber reviewing his month notices several fuel charges without receipts and a few hand-typed entries with no description. He asks himself whether something is wrong with his books.

The month-end-prep skill in Anthropic's small-business plugin addresses this in its QuickBooks reference, which distinguishes bank-feed transactions from manual entries. According to the reference, bank-feed transactions have the `PrivateNote` field set to "bank feed" or similar, while manual entries often lack a memo, the free-text description on a transaction. Neither trait signals a problem on its own. Knowing how an entry arrived does help explain why a transaction might lack a receipt.

If the plumber's fuel charges show "bank feed" in `PrivateNote`, that offers a possible reason for the missing receipts. His hand-typed entries without memos follow a common pattern for manual entries.